Loneliness, stress, or simply a rough day is reason enough to get in touch, and no one has to reach a threshold of "bad enough" first. A person also doesn't have to prepare anything or say who they are, and they share only what they are comfortable sharing. This is how the crisis helplines that Claude surfaces work: anonymous contact is allowed, and people who are not in crisis are welcome to use them.